# Upgrade checklist: behavior that changed in Claude Code 2.1.76, 2.1.77 and 2.1.78

Anyone moving Claude Code from a release older than 2.1.76 to 2.1.78 or later can check these points.

1. **Do any commands pass several paths to one `--plugin-dir`?** Since 2.1.76 the flag takes a single path. Write it once per directory:

   ```bash
   claude --plugin-dir ./first --plugin-dir ./second
   ```

2. **Does anything give the Agent tool a `resume` parameter?** Version 2.1.77 removed it. Continue a previously spawned agent with `SendMessage` instead:

   ```
   SendMessage({to: agentId})
   ```

   If the agent has stopped, `SendMessage` resumes it in the background automatically, where it used to return an error.

3. **Do team notes mention `/fork`?** The command became `/branch` in 2.1.77. Typing `/fork` still works, since it remains an alias.

4. **Is `sandbox.enabled: true` set?** Earlier versions turned the sandbox off without notice when its dependencies were missing. The 2.1.78 security fix shows a visible startup warning in that case, so watch for it after upgrading.

5. **Do plugins still pass validation?** `claude plugin validate` checks more from 2.1.77. It reads skill, agent and command frontmatter as well as `hooks/hooks.json`, and it reports YAML parse errors and schema violations.

Two additions are optional to adopt. `/copy` takes an index as of 2.1.77, so `/copy N` copies the Nth-latest assistant response. In a large monorepo, the `worktree.sparsePaths` setting from 2.1.76 restricts the checkout made by `claude --worktree` to the directories you need, using git sparse-checkout.